Hours computed on `fusion_default` cutting data never count as geometry-derived, and neither do hours from an unconfirmed model that the estimator has not cleared. To qualify, the CAM path or the feature path must work from cutting data whose `cutting_data_basis` is `plant_library` or `estimator_entered`, and from a geometry estimate with `approval.status` of `confirmed`. A `draft` estimate passes only on the estimator's explicit, recorded say-so in that run. Hours meeting these tests sit at rung 3 of the four-rung hours ladder in Anthropic's Claude for Manufacturing `quote-build` skill.